**Q: Our team just finished a long technical back-and-forth about a new feature, and I'd love to get it into a plan with the diagrams right there in the doc. A colleague told me the Whimsical plugin for Claude is meant for this sort of thing. Was she right?**

She was. Turning a technical discussion into an implementation plan, with diagrams embedded directly in the document, is one of the use cases that the Whimsical plugin's Claude marketplace listing names. The listing gives two others alongside it: brainstorming with sticky notes and mapping team processes. The finished plan is saved in your Whimsical workspace, so your teammates can keep editing it there.